Anthropic checks Okta tokens presented for Claude API Workload Identity Federation against one fixed string, `https://api.anthropic.com`. To get that string into every issued access token, an administrator enters it on the Okta custom authorization server that issues the tokens. The setting is the server's audience, and it surfaces in each token as the `aud` claim.